**Extracting only the summary text from Claude's reply**

An application that wants nothing but the summary needs both ends of the reply cleaned. First, the prompt says "Wrap your entire summary in <summary></summary> tags." The front is then cut in Python, where `get_text` is a helper returning the response text:

```python
get_text(response).split("<summary>", 1)[-1].strip()
```

That expression discards the opening tag and whatever precedes it. The closing tag needs no string handling, because the request already trims it. In the Claude Cookbook's "Summarization with Claude" guide, published August 7, 2024, this is done by giving `client.messages.create` the argument `stop_sequences=["</summary>"]`.